`stop_sequence` names two things in a Claude Messages API response. As a value of `stop_reason`, it says that Claude emitted one of the custom strings listed in the request's `stop_sequences` parameter. As a top-level response field, it identifies which of those strings fired. For a request sent with `stop_sequences=["END", "STOP"]`, check the stop reason first, then read the field to learn whether `END` or `STOP` ended the output.